**Runtime: when it accrues with async tools**

Runtime accrues whenever a Claude Managed Agents session with async tools is `running`, including stretches where the agent only waits for a script or a call the server runs. A call that waits on you adds none once nothing else runs and the session is idle. A refusal or error can stop the agent and leave scripts open. Those scripts accrue runtime while working, and can also do so while the server has paused them because the agent has a lot of unread output. A `user.interrupt` ends them.